For a new chemical entity, planning draws on precedents that share the condition or mechanism of action. Claude looks for them in ClinicalTrials.gov and Drugs@FDA and notes the special population studies (pediatric, geriatric, renal/hepatic impairment), the usual primary and secondary endpoints, how many pivotal trials were required, how large the safety database had to be, and how Phase 1, 2 and 3 studies were designed for similar indications. This research is the new drug application (NDA) track of Anthropic's clinical-trial-protocol skill, kept in the anthropics/healthcare GitHub repository.